**Q: `DISABLE_COMPACT` vs `DISABLE_AUTO_COMPACT` in Claude Code: same thing?**

They differ in scope. Setting `DISABLE_COMPACT=1` shuts off every form of compaction in Claude Code. That covers the manual `/compact` command and the summarize options in the rewind menu, not just the automatic kind.

`DISABLE_AUTO_COMPACT=1` is narrower. It disables automatic compaction and idle compaction, but you can still run `/compact` whenever you choose.

Choose `DISABLE_COMPACT` when no compaction should happen at all, even on request:

```bash
export DISABLE_COMPACT=1
claude
```

If `/compact` or the rewind menu's summarize options are unavailable and you didn't intend that, check whether `DISABLE_COMPACT` is set in your shell or under the `env` key of a settings file.